**Q: I'm mapping Claude's Sessions API thread routes to OpenTelemetry span names. Does the thread stream live at `/events/stream`, like the session one?**

No, the thread stream's path ends in `/threads/{thread_id}/stream`, although its span name includes `events`. The five thread spans, emitted by both the Anthropic SDK and the Claude API, map like this:

| Span | Endpoint |
| --- | --- |
| `anthropic.sessions.threads.list` | `GET /v1/sessions/{session_id}/threads` |
| `anthropic.sessions.threads.retrieve` | `GET /v1/sessions/{session_id}/threads/{thread_id}` |
| `anthropic.sessions.threads.archive` | `POST /v1/sessions/{session_id}/threads/{thread_id}/archive` |
| `anthropic.sessions.threads.events.list` | `GET /v1/sessions/{session_id}/threads/{thread_id}/events` |
| `anthropic.sessions.threads.events.stream` | `GET /v1/sessions/{session_id}/threads/{thread_id}/stream` |

Archiving is the only `POST` among them.